The Exa connector in the Claude marketplace lists two tools by name:

- `web_search_exa`
- `get_code_context_exa`

Both identifiers end in the suffix `_exa`, matching the connector's name. No other tools appear under the Tools heading of Exa's listing on claude.com, where the connector is summarized as "Web Search + Code Docs Search."